Seeing `thinking.types.disabled.supported` as `false` beside `thinking.types.between_tools.supported` as `true` in a Claude Models API response means two things. A request with `thinking: {type: "disabled"}`, meant to turn thinking off, gets a 400 error. A request with `thinking: {type: "between_tools"}`, which turns off up-front thinking, is a setting the model accepts, though other reasons such as effort level can still cause rejection. Claude Sonnet 5.5 reports this combination.